**Formatting merged results for a museum guide's search tool**

Visitors ask a museum guide app about an exhibit, and its search tool splits each question into three sub-queries before returning a list for each to the Claude API. A popular catalogue paragraph often appears in all three lists. The developer plans to keep the first copy and write "already shown above" for the others.

Removing the repeats is right, but the pointer is the wrong replacement: faced with it, the model may search again or drop facts it needed. The tool should instead print each passage once, tag it with the queries that returned it, and keep the label Claude cites it by. An illustrative layout:

```
[cat-12] returned by: query 1, query 2, query 3
<full passage text>
```

Results from earlier turns stay as they are, and the change can be skipped when repeats are a small share of input tokens.